At month's end, a bookkeeper for an architecture firm needs to review what the firm paid for Claude and how much it was used. Her checklist says to open "History," but she can't find a page with that name in the admin area, and the other money-related pages seem to have moved.

Her checklist predates the new Organization settings menu in Claude, which Anthropic announced on Dec 10, 2026 as rolling out on Team and Enterprise plans. In that menu, Billing and Usage sit in a new section called Spend. The page formerly called History is now named Billing history.

She makes two edits to the checklist. The steps for Billing and Usage now begin with opening the Spend section, one of the menu's collapsible groups of pages. The step that said History now says Billing history.